After marking a prompt for caching with `cacheControl`, a PHP developer can confirm from the Claude API response whether the cache is being hit. The evidence is in the usage data attached to the returned message. In the Anthropic PHP SDK, the two camelCase fields to check are `$message->usage->cacheReadInputTokens` for reads and `$message->usage->cacheCreationInputTokens` for creation.